The Design systems setting of a Claude Team or Enterprise organization gates moves from standalone Claude Design. While it is off, design systems don't move, though "Move everything" still moves projects and templates. No one can pick a design system for new decks, designs or chats, and no default applies. Nothing is deleted, and existing design systems still open from their links, except with the HIPAA-ready configuration, where they don't open until the setting is back on. After an Owner turns it on, "Move what's left" in the Artifacts page banner or the Claude Design menu moves the rest.